**First time publishing to the MCP Registry here. My analytics server is hosted and checks an API key header. Could you show me what the remote entry should actually look like?**

Each object in the `remotes` array of `server.json` describes a remote endpoint. For a server reached over the Streamable HTTP transport that expects an `X-API-Key` header, the entry can be written like this:

```json
{
  "type": "streamable-http",
  "url": "https://analytics.example.com/mcp",
  "headers": [
    {
      "name": "X-API-Key",
      "description": "API key for authentication",
      "isRequired": true,
      "isSecret": true
    }
  ]
}
```

The `type` selects the transport, the `url` gives the endpoint, and `headers` instructs MCP clients to send that HTTP header. Replace the example URL with your own, which must be publicly accessible. Keep in mind that the MCP Registry is in preview, and breaking changes or data resets may occur before general availability.